# How to Locate a Cache-Breaker With Claude API Cache Diagnostics

A cache-breaker is anything that makes a request stop matching the prefix cached from the request before it. Cache diagnostics reports where consecutive requests diverged, with no need to log payloads. Check availability first: not every platform offers it, and on the others you diff request payloads yourself.

**Step 1: Establish that something is wrong.** Read usage on a warmed-up loop. Healthy traffic shows `cache_read_input_tokens` dominating `input_tokens`, with `cache_creation_input_tokens` near one turn's worth. Writes the size of the whole conversation are the warning sign. Rule out two harmless causes, neither of which has a fix: input made mostly of unique per-request payload, which can never cache, and misses produced by concurrent batch requests.

**Step 2: Add a `diagnostics` object to every request.** The first request has no predecessor:

```json
{"diagnostics": {"previous_message_id": null}}
```

Each later request passes the `id` of the previous response:

```json
{"diagnostics": {"previous_message_id": "<id of the previous response>"}}
```

These fragments sit alongside your other request fields. Anthropic's Cache diagnostics documentation has the current shape.

**Step 3: Read the response's `diagnostics` object.** It names the point of divergence.

**Step 4: Match it to a known cause.**

- Dynamic content placed above a breakpoint.
- A changed `thinking` setting or top-level `effort`.
- A structured-output format that was set or altered.
- A `speed` switch, or a task budget changed mid-task.
- A context-editing pass; every pass breaks the cache.
- A thinking block the API dropped, which changes the messages cache from that block onward.
- A different model, since caches are kept per model.

**Step 5: Fix it and repeat Step 1.** Run the same usage check after any future change to prompt assembly.